`Monitor` allow rules are dropped when Claude Code enters auto mode, the permission mode where a classifier model reviews actions instead of you. The reason is that Claude Code runs Monitor commands through the shell. Before v2.1.236, Claude Code left these rules in effect in auto mode, so a rule that matched the whole tool approved Monitor commands without classifier review. Like other dropped rules, they are restored when you leave auto mode.